**Q: How does Anthropic come to trust the certificate on our `mcp-proxy`? I assumed I'd be generating and renewing it by hand for our Claude Enterprise MCP tunnel.**

In a typical install, the `setup` component does that work. It creates two things: the server certificate for `mcp-proxy`, and the certificate authority (CA) that signs that certificate. It then uses a setup token to add the CA to your tunnel, and this is what lets Anthropic verify the proxy's certificate. Renewal comes from scheduled runs of `setup`, so the component matters after the first deployment too.

Be aware that `setup` relies on the tunnel certificate API, which is in beta, unless you use your own certificates.